The fields of `external_user_details` in a Claude API `UserProfile` object describe the platform's customer, as the platform states it:

- `account_status`: `active`, `suspended` or `blocked` on the platform.
- `entity_type`: `individual`, `business`, `non_profit` or `government`.
- `country`: an ISO 3166-1 alpha-2 code.
- `email_hash` and `name_hash`: hashes of the email address and name, computed by the platform.
- `onboarded_at`: account-opening time in RFC 3339 format (UTC).
- `reference_id`: the platform's own reference for the entity.

Each is `null` until supplied and none is verified by Anthropic. The legacy `user-profiles-2026-03-24` and `user-profiles-2026-08-18` beta headers omit the object.